**Deciding whether a shorter prompt will feel faster**

Start by identifying the wait that counts in your Claude API application. A user watching for a reply to begin cares about the first token, and giving the model less to read shortens that delay. A job judged on when it finishes is different: writing output usually takes most of its time, so fewer input tokens mainly lower the bill. Prompt trimming therefore counts as a latency lever in the first case and largely as a cost measure in the second.